"Generalize, don't memorize" is a rule for proposing changes when hill-climbing a Claude-powered app on an eval, meaning improving it round by round against a fixed set of cases split into train and held-out test portions. The rule says a change should describe the failure behavior and leave out the failure content. Copying specific nouns or phrases from train cases into the prompt breaks it: this is the fastest route to an overfit change, one that raises the train score and does nothing on held-out cases.